Requiring a digit somewhere in a string by means of a lookahead doesn't work in Claude structured outputs:

```json
{ "type": "string", "pattern": "^(?=.*\\d)\\w+$" }
```

Lookahead and lookbehind assertions are outside what the `pattern` keyword supports. So are the word boundaries `\b` and `\B`, group backreferences like `\1` and `\2`, and complex `{n,m}` quantifiers spanning large ranges. A complex regex might produce a 400 error, whereas a simple one works well. On Claude 5.5 and earlier models, certain schema rules and limits are different.